The engineer at a property-management company finds one certificate on the Claude Enterprise MCP tunnel that matches nothing in her list. She recalls a failed certificate swap months ago, but nobody wrote down the fingerprint. Can that explain the entry?

The tunnel check allows a certificate authority (CA) with no record, old or new, to account for one certificate, but only when all three conditions are true:

1. A case for a CA that the fingerprint command doesn't print applies. These cases are a failed or unfinished replacement or lost CA whose certificate a proxy might still serve, a previously connected install that prints nothing or a fingerprint missing from **Certificates**, or a return to the old CA.
2. A running proxy might still serve that CA.
3. You have no record of its fingerprint.

When all three hold, the Owner revokes no certificate on the tunnel, contacts the Anthropic account team, and still checks the tokens.